During a busy release afternoon, Aisha's deployment pipeline tries to change where her organization's Claude spans are sent, and the step fails with status 409. A colleague was editing the same export settings at that moment.

This is the Claude API's response to overlapping changes on a telemetry destination, the OpenTelemetry endpoint that receives an organization's spans. If another request changes the destination while an update through `POST /v1/organizations/telemetry_destinations/{destination_id}` is running, the API returns a 409 `conflict_error`.

The fix has two steps, in order: read the destination again, then retry the update. For Aisha's pipeline, that means catching the `conflict_error`, fetching the destination's current values, and sending the update once more. The fresh read also shows her what the destination looks like after her colleague's change.